Before rolling out a plugin whose server asks staff to sign in, a systems administrator wants to know where those sign-ins land on disk and what can read them.

In Claude Desktop on third-party (3P), the OAuth tokens from a sign-in to a plugin server outside **Code** can be read by any program that runs under the user's OS account. On Windows and Linux, they are in an unencrypted `.credentials.json` file under `plugin-mcp-auth/` or `connectors/*/plugin-mcp/` in the application-data directory. On macOS, they go to the login keychain, or to that same file if the keychain rejects the write. Tokens from a sign-in made in **Code** are kept in Claude Code's own credential store. For her Windows fleet, the administrator notes the two folder paths and that the file is unencrypted.